**Q: Is Claude in Excel limited to what's already in my workbook? I'd like outside market data, and I also repeat the same kind of task often.**

Claude for Excel has a feature for each need. Connectors pull external context into your workbook; S&P Global, LSEG, and Daloopa are examples. Skills are reusable task recipes, and the add-in applies the Skills you have enabled automatically while you work. So a connector addresses the outside data, and a Skill addresses the repeated task.

On Windows, some users have been missing their uploaded skills in the Claude add-in after the September and October 2026 Microsoft 365 updates, an issue Anthropic is working with Microsoft to solve. Claude for Excel is available on Pro, Max, Team, and Enterprise plans.